Totals from a theater's ticket-sales assistant don't match the box office. The assistant receives the season's sales table as text inside the prompt and is asked for revenue per show.

Moving the table out of the prompt is the fix on Claude Platform: upload it through the Files API and let Claude compute over it with code execution. Anthropic compared both approaches on 25 aggregate questions about a 1,862-row public CSV, with reference answers computed by pandas. With the table pasted in, Claude Sonnet 5 scored 7 of 25 and the run cost $5.01. With the file uploaded and code execution available, it scored 25 of 25 for $0.40, about a twelfth of the cost.

Claude Opus 5 showed the same pattern. The dollar figures come from runs in which neither approach used prompt caching.